**Q: Wouldn't it be friendlier for the Rust SDK to check media types and lengths itself, and tidy up the request before sending it to the Claude API?**

The CLAUDE.md in Anthropic's anthropic-sdk-rust repository rules that out. A client library sends what the caller passed, and it doesn't hoist, merge, reorder, default or drop parts of a request the caller built. Validation is left to the API, which rejects media types, lengths and formats it doesn't support and gives the caller an actionable error. A client-side check is for something the API never sees, such as the size of a local file. If the client needs a cap for its own safety, that cap has to be configurable.